**Q: Two of us used `/claude-api build-eval` this week. Priya wants to push her score up, and I want to move my app to a newer Claude model. Same next step?**

You need different commands from the claude-api skill, because the follow-on depends on why the eval was built. With her eval and baseline score delivered, Priya goes to `/claude-api hillclimb`, the command for hill-climbing on that eval, meaning working to raise its score. You go to `/claude-api migrate`, the next command when the aim is a move to a newer model. That pointer carries a condition: it applies when the move has not been made yet.